**Step by step, what happens inside a Claude Managed Agents session once it has an outcome?**

An outcome, a beta feature, describes the end result that you want and how its quality is measured. With one defined, the session runs an evaluate-and-revise cycle:

1. The agent produces an artifact, such as a spreadsheet.
2. A grader, provisioned automatically, evaluates that artifact against your rubric, which is a markdown list of scoring criteria.
3. The grader's feedback is handed back to the agent.
4. The agent revises, and the artifact is evaluated again.

The agent keeps working toward the outcome through these rounds. The optional `max_iterations` field on the `user.define_outcome` event bounds the cycle: it defaults to 3 and accepts at most 20.